# Troubleshooting `skills/get` on MCP servers that serve skills

The cases below apply to hosts and servers implementing SEP-2640 (Skills Extension, created 2026-04-23), under which Model Context Protocol servers publish Agent Skills as resources. A skill's entry holds its `uri`, `frontmatter` and `resources`, and `skills/get` fetches one entry by URI.

**The call fails with `-32602`.** That is Invalid params, the error a server is required to return when the URI matches none of the skills it serves. You will recognize the code from `resources/read`, which returns it for unknown resources. Confirm that you sent the URI of the `SKILL.md` file itself, for example `skill://pdf-processing/SKILL.md`, and not the skill's directory.

**The server rejects a skill that it serves but leaves out of `skills/list`.** The fault is on the server. Listings may be partial or empty, yet `skills/get` MUST answer for every served skill, listed or not. That guarantee is what allows an unlisted skill to be verified against its digests and content-bound, meaning that approval is tied to its set of resources.

**A fetched file no longer matches its digest.** One possible cause is staleness: entries from either method are point-in-time snapshots, and the skill may have been updated since. Corruption or tampering would look the same, so do not use the unverified content. Call `skills/get` again to refresh that one skill without walking the whole catalog, then continue from the new `resources` set, which revokes any content-bound approval because it differs.

**The `resources` field is a string instead of an array.** The value `"resources": "dynamic"` marks a skill whose content is generated dynamically. Switching methods will not produce digests, because `skills/list` and `skills/get` report such a skill the same way.